**Foundry, Anthropic-hosted. Full model list for adaptive thinking?**

Seventeen Claude models support it there, all through the Messages API. Adaptive thinking means that you set no token budget and Claude works out for each request whether to reason and how much.

On Microsoft Foundry (hosted on Anthropic), the list is Claude Haiku 5.5; Claude Sonnet 4.6, Claude Sonnet 5, Claude Sonnet 5.5 and Claude Sonnet 5.6; Claude Opus 4.6, Claude Opus 4.7, Claude Opus 4.8, Claude Opus 5, Claude Opus 5.5 and Claude Opus 5.6; Claude Fable 5, Claude Fable 5.1 and Claude Fable 5.2; and Claude Mythos 5, Claude Mythos 5.1 and Claude Mythos 5.2.

This list applies only to the Anthropic-hosted option. Microsoft Foundry (hosted on Azure) has its own, shorter list of seven models.